Every Monday, a claims intake supervisor faces a pile of incoming paperwork that her team will need days to sort, while adjusters wait for files. Anthropic's case study on DXC Technology reports what happened to that kind of queue for carriers running claims through DXC's platforms. With Claude, intake backlogs that had run days dropped to minutes or less, and each document is classified in under a second. The case study says the speed compounds in two ways. Faster settlement means lower severity, since claims that take longer to settle cost more. Adjusters also get to focus their judgment where it matters rather than spreading it across everything. These are results that the case study reports for DXC's carrier customers.